When Claude runs many tasks as separate threads in a project, you don't have to re-explain the goal, the rules, or where the code lives every time. Claude Code Projects, in public beta on Pro, Max, Ultra, Team, and Enterprise plans, keeps that context across threads through things configured a single time: notes Claude keeps in project memory, the text of the project instructions, and the repositories, files, and environment attached to the project. Together these form the project's standing context.